**`input` and its companions in a `tool_use` block**

`input` is the object of arguments in a Claude API `tool_use` block, and it conforms to the `input_schema` of the tool being called. Next to it, `name` tells your code which tool to run, and `id` is a unique identifier for this block that later lets the result be paired with the call.

```json
{
  "type": "tool_use",
  "id": "toolu_01A09q90qw90lq917835lq9",
  "name": "get_weather",
  "input": { "location": "San Francisco, CA", "unit": "celsius" }
}
```